**`client.files().upload(params)` in the Anthropic Java SDK**

`client.files().upload(params)` takes a `FileUploadParams` object and returns a `FileMetadata`; both types live in `com.anthropic.models.files`. The file itself is passed to the builder's `file(...)` method as a `com.anthropic.core.MultipartField`, which carries the content as an `InputStream` along with its content type. For a local PDF, `Files.newInputStream` opens the stream and the content type is `application/pdf`.

```java
FileUploadParams params = FileUploadParams.builder()
    .file(
        MultipartField.<InputStream>builder()
            .value(Files.newInputStream(Paths.get("/path/to/file.pdf")))
            .contentType("application/pdf")
            .build()
    )
    .build();

FileMetadata fileMetadata = client.files().upload(params);
```